**Safety Cases on Claude Models on Google Cloud (Google managed)**

Enterprise Frontier Safeguards (EFS), a beta feature that Google Cloud labels Preview, keeps retained prompts and responses in a bucket in the platform's own Google Cloud project. The bucket is also where the platform handles Safety Cases. A Safety Case is what appears when automated review finds possible misuse.

The exchange uses two paths in one bucket. Cases arrive in `gs://YOUR_BUCKET/review-cases/`. The platform investigates the case and then saves a response file at `gs://YOUR_BUCKET/review-responses/CASE_ID.json`, substituting the case's `id` for `CASE_ID`. The deadline is 7 calendar days, and Anthropic may take action if it is missed.

Much EFS material is written for Claude Platform, and the Google-managed offering departs from it on three points about cases:

| Topic | Claude Models on Google Cloud (Google managed) |
| --- | --- |
| Bucket paths | The paths above, which include no organization ID |
| Case ID | A UUID without the `rvc_` prefix |
| Safety Cases API | Not available |

These points shape any tooling. A script that filters for IDs beginning with `rvc_` would match no case here, and one that inserts an organization ID would build the wrong path.

A further difference concerns how traffic is divided. Claude Platform uses a workspace to separate EFS traffic from the rest, while here the Google Cloud project forms that line. Inside the project, every end customer shares the same bucket and encryption key for a given region. If a regional bucket or key becomes unavailable, all end customers who use it are affected, and nobody else is.